A game developer enabled his playtesters' group with the option to handle every message, yet the bot still sees only the ones that tag it or reply to it.

```
/telegram:access group add -1001654782309 --no-mention
```

The cause is on Telegram's side. Bots default to a server-side privacy mode that filters group messages before they reach the bot's code, delivering only @mentions and replies. This matches the default `requireMention: true` in the Telegram plugin for Claude Code, so it normally goes unnoticed. Using `--no-mention` requires turning privacy mode off as well: message @BotFather, send `/setprivacy`, pick the bot, and choose **Disable**. Without that step, Telegram never delivers the other messages, whatever the plugin's local config says.